Samira administers Claude Code on Microsoft Foundry and is drafting a checklist for letting developers load procedures from their own servers. She pencils in a line saying that the tool will hold back by itself if anything in the company's Anthropic account settings rules this out.

That line is wrong for MCP skills, the skills that Model Context Protocol servers provide. On a cloud provider such as Microsoft Foundry or Amazon Bedrock, Claude Code doesn't check the compliance settings of the Anthropic organization. The decision belongs to the administrator. An organization that has HIPAA or zero data retention requirements must decide whether they allow MCP skills before setting `disableDirectMcpSkills` to `false` in managed settings, which is the step that turns the skills on.

Samira replaces the line with a manual review step placed ahead of the settings change.